**Linking is checked as strictly as reading**

Turning a value into a hyperlink may feel safer than opening the file behind it, but hand-built eval and hillclimb pages in the `claude-api` skill apply one test to reading, inlining and linking. A record pointing to a URL or an absolute path is rejected, and so is one that climbs with `..` or leads through a symlink. Only a regular file inside the flow directory passes (on an inputs review page, inside the inputs' own directory). The test covers every path taken from the data, ids and `ref` values included.